**Three timestamps and four identifiers: a Python walkthrough**

An OCSF 1.6.0 event built from a Compliance API Security posture activity records time in three places. OCSF is the Open Cybersecurity Schema Framework, an open schema for security events, and your own pipeline performs the mapping between reading an activity and storing it.

`time` is `created_at`, an RFC 3339 string, expressed as milliseconds since the Unix epoch and truncated to a whole number. `metadata.original_time` holds the same string untouched. `metadata.logged_time` has no counterpart in the activity: it is when you stored the activity (`stored_at`), also in epoch milliseconds.

```python
from datetime import datetime, timedelta, timezone

EPOCH = datetime(1970, 1, 1, tzinfo=timezone.utc)

def base_fields(activity, stored_at_ms):
    created = datetime.fromisoformat(activity["created_at"].replace("Z", "+00:00"))
    return {
        "time": (created - EPOCH) // timedelta(milliseconds=1),
        "metadata": {
            "original_time": activity["created_at"],
            "logged_time": stored_at_ms,
            "uid": activity["id"],
            "event_code": activity["type"],
            "tenant_uid": activity["organization_uuid"],
            "version": "1.6.0",
            "profiles": ["host"],
            "product": {"vendor_name": "Anthropic", "name": "Compliance API"},
        },
        "unmapped": {"organization_id": activity["organization_id"]},
    }
```

Given `2026-11-12T15:04:32.517208Z`, the floor division returns `1794495872517`. The last three digits, `208`, survive only in `metadata.original_time`.

The identifiers need no conversion. The activity's `id` becomes `metadata.uid`, its `type` becomes `metadata.event_code`, and `organization_uuid` becomes `metadata.tenant_uid`. The tenant is the UUID, not the `org_`-prefixed `organization_id`, which is kept in `unmapped.organization_id`. The version, the `host` profile and the two product names are fixed values that the function supplies.

This fragment assumes all five activity fields are present; a full mapper omits the attribute for an absent or `null` field. The attribute names follow OCSF 1.6.0 and must be checked again if you validate against another version.